An IT lead at a food plant is asked whether the site's data is good enough to rank its most troublesome machines. Maintenance records arrive as a scheduled export, and one older building's equipment is not in them at all.

The bad actor ranking in the Claude for Manufacturing plugin's breakdown-diagnosis skill needs maintenance history across the asset base rather than for one machine, and it behaves according to what is available:

- Live maintenance history for all assets gives a full ranking.
- Exported maintenance history gives a full ranking at the export's freshness, which is stated.
- Partial asset coverage means ranking what is covered, listing what is not, and never implying the uncovered assets are clean.

For this plant, Claude would rank the covered assets at the export's stated freshness and list the older building's machines as uncovered.